At least one year separates launch from the earliest possible retirement of Anthropic's model for high-volume classification, extraction, and routing. The year began with the release on October 7, 2026, and the commitment is that retirement comes no sooner than October 7, 2027. These dates belong to Claude Haiku 5.5, called on the Claude API as `claude-haiku-5-5`. Retirement commitments for every Claude model appear on Anthropic's Model deprecations page.